**Change review wants the side effects listed**

*I'm filing a change request to publish split OAuth metadata for our MCP tunnel in Claude Enterprise. The reviewer asked what else it could break. What do I write?*

List two effects. Split metadata puts the tunnel hostname of the authorization server's route into your two metadata documents, and other software reads those documents too.

First, `issuer` becomes the route's tunnel hostname, such as `https://auth.abc123.tunnel.anthropic.com`. Check each other application that validates it.

Second, every client that reads the two documents gets tunnel hostnames, which accept connections only from Claude. Clients on your own network, such as Claude Code on a member's computer, then can't sign in. If you have any, withdraw the request and set **Tunnel OAuth configuration** on the connector instead, which leaves the documents unchanged.